**Our company runs its own GitLab server rather than gitlab.com. I assumed `/ship` is only for the public hosts. True?**

No. Claude Code's `/ship`, which opens a pull request, reviews it, and has Claude work on feedback and failing checks, can run against your company's own server. Type your repository's web address as the argument to `/ship` or `/steward`, and that connects a self-hosted GitLab or Bitbucket server. For hosts other than GitHub, you need Claude Code v2.1.348 or later.

Claude Code reads and writes through the server's web API and can send it git's token or password for the repository's HTTPS address, or your `glab` token. For a self-hosted server, it asks you first.